The runner in a minimal Claude API cost eval is a script that handles one configuration per invocation. It sends the frozen inputs (a fixed set of real requests) through that configuration, stores every output together with `response.usage`, and reports pass rate and cost per task. A sweep is simply a loop over configurations. Because these calls are billed, the expense is estimated and approved beforehand as inputs × configs × baseline cost per task.